Reviewing a Rust pull request for a public library's interlibrary-loan agent, a Python developer sees a chain of empty parentheses and suspects her colleague called the wrong thing to check the backlog.

The chain is correct. In self-hosted Claude Managed Agents (beta), reading queue statistics and stopping a session share one namespace per SDK, spelled in each language's style:

| SDK | Queue statistics call |
| --- | --- |
| Python, TypeScript, Ruby | `client.beta.environments.work.stats()` |
| Java, Rust | `client.beta().environments().work().stats()` |
| PHP | `$client->beta->environments->work->stats()` |
| Go, C# | `client.Beta.Environments.Work.Stats()` |

Replacing the last name with `stop` (`Stop()` in Go and C#) gives the call that shuts down a session, such as `client.beta().environments().work().stop()` in Rust. From a terminal, the `ant` CLI offers `ant beta:environments:work stats` and `ant beta:environments:work stop`.